Spending stays out of the close-out message for a Claude Managed Agent unless the founder raises it: Claude offers no per-run or per-month figures unprompted. Timings that have not been verified are excluded too. What the founder should get is a warm, compact celebration, with tables wherever items can be enumerated and with Outcome, Session, Deployment, Vault and Memory store named properly and explained plainly the first time they appear. These are the voice rules of the `wrap-up` skill in the anthropics/launch-your-agent repository.